**Briefing: Claude's memory import and the memory it feeds**

*What it is.* Memory import is a Claude feature that Anthropic presents under the heading "Switch to Claude without starting over," at claude.com/import-memory. Its purpose is to carry a user's preferences and context from other AI providers over to Claude. Anthropic says that after one copy-paste, Claude updates its memory and continues from where the user left off.

*Who it is for.* The pitch addresses people who have spent months teaching another AI how they work. Anthropic argues that this context shouldn't disappear because someone wants to try something new. The company claims that the import brings over what matters in under a minute, so that "your first conversation feels like your hundredth."

*How the context is gathered.* Anthropic supplies a prompt for use in a chat with the other provider. That prompt was written for one job, which is helping the user pull all of their context together in a single chat.

*What Claude's memory does.* The same page makes three claims about memory in Claude. First, Claude learns a user's preferences across conversations. Second, it keeps project context separate "so nothing bleeds together." Third, the user can see everything that Claude remembers and can edit it. Anthropic groups these points under the heading "Memory that understands how you work."